**Worked example: a bordered rectangle with a centered white label**

Suppose a pitch deck has a rectangle, already created with python-pptx, that needs a colored fill, a darker border and a white label in its middle. The PowerPoint XML Reference, part of the pitch-deck skill in the Pitch Agent plugin of anthropics/financial-services, shows the XML that produces this look. It reserves direct XML editing for properties that python-pptx does not expose.

Fill and border both belong in `<p:spPr>`, the shape's properties element:

```xml
<a:solidFill>
  <a:srgbClr val="E67E22"/>
</a:solidFill>
<a:ln w="12700">
  <a:solidFill>
    <a:srgbClr val="D35400"/>
  </a:solidFill>
</a:ln>
```

The outer `<a:solidFill>` paints the interior. The `<a:ln>` element draws the border in its own color, and its `w` attribute gives the width in EMUs. At 12700 EMUs to the point, this border is 1 point wide. Both color values are placeholders for brand colors.

The label goes in `<p:txBody>`:

```xml
<p:txBody>
  <a:bodyPr rtlCol="0" anchor="ctr"/>
  <a:lstStyle/>
  <a:p>
    <a:pPr algn="ctr"/>
    <a:r>
      <a:rPr lang="en-US" sz="1600" b="1">
        <a:solidFill>
          <a:srgbClr val="FFFFFF"/>
        </a:solidFill>
      </a:rPr>
      <a:t>Label Text</a:t>
    </a:r>
  </a:p>
</p:txBody>
```

Centering takes two settings in two places. On the body properties, `anchor="ctr"` centers the text vertically. On the paragraph properties, `algn="ctr"` centers it horizontally.

The white color is set at the level of the run, the `<a:r>` element that holds a piece of text. A solid fill of `FFFFFF` is nested inside the run's `<a:rPr>`. The document's separate pattern for white text on dark or colored backgrounds uses the same nesting, with the attributes `sz="1000" b="1" i="1"` on `<a:rPr>`.